**The phone loses a coding session halfway through the afternoon**

Priya, a backend developer at a logistics company, was steering a database refactor on her office laptop from her phone when the link went dead. Her Wi-Fi looked fine, but Claude Code showed:

```text
Remote Control was turned off by your organization's policy
```

She had been using Remote Control, the Claude Code feature that connects claude.ai/code or the Claude mobile app to a session running on your own machine. This message points at the organization, not the network: its policy stopped allowing Remote Control while her session was connected, so Claude Code disconnected it. On Team and Enterprise plans, an Owner controls the Remote Control toggle in the Claude Code admin settings, which makes an Owner the person to ask. Remote Control won't reconnect by itself; she has to turn it on again after the organization allows it.